**Postmortem: two false alarms in a gallery built on Claude's code execution tool**

*Background.* Our gallery asks Claude, through the Claude API, to render images in the code execution sandbox. Each `bash_code_execution` call gets a fresh, empty `$OUTPUT_DIR`, and files at its top level when the command ends are returned as `file_id` entries. We download those through the Files API, then publish resized thumbnails.

*Alarm one: "corrupted downloads."* A monitor compared the byte count Claude listed inside the container with the byte count we downloaded, and every PNG came out larger. Nothing was corrupt. Supported image, video and audio files from the sandbox carry C2PA Content Credentials, a signed manifest in the metadata, when downloaded via the Files API. We had never requested this, and no request change is needed for it. The manifest adds a few kilobytes, so both size and checksum differ from the in-container copy, while the visible image is unchanged.

*Alarm two: "these thumbnails aren't from Claude."* An editor checked published thumbnails with c2patool, the open-source command-line utility, and found no credential. Our thumbnail step re-encodes each PNG as a JPEG. Re-encoding and format conversion remove the credential, as do screenshots and tools that strip metadata, so its absence says nothing conclusive about origin.

*Changes made.*

1. The monitor no longer compares downloads with sizes or checksums taken inside the container.
2. Checksums are computed on the downloaded file and compared against that baseline afterward.
3. Original downloads are kept beside the thumbnails, and credential checks with a C2PA-compatible tool run on the originals.